# Troubleshooting: new system prompt text is ignored after `--continue` or `--resume` in Claude Code

**Symptom.** You edit the text passed to `--append-system-prompt` (or another system prompt flag such as `--system-prompt`), return to an existing conversation with `--continue` or `--resume`, and the old instructions are still the ones in effect.

**Cause.** By default, Claude Code reuses the system prompt that it recorded on the conversation's first request. Flag text that differs on a later launch is held back: it applies after the conversation is compacted, or when you begin a new conversation.

**Fix while you are still tuning the wording.** Pass `--system-prompt-snapshot off`, which makes Claude Code rebuild the system prompt on every request instead of reusing the recorded one. The flag requires Claude Code v2.1.257 or later and suits repeated `--continue` runs in which the text changes each time:

```bash
claude -c --append-system-prompt "Draft rules" --system-prompt-snapshot off
```

**Fix when the earlier history doesn't matter.** Drop `-c` or `-r` and start a new conversation, whose first request builds the prompt from your current flags.

**If a teammate cannot reproduce the symptom.** Compare versions with `claude -v` and check which platform each session runs on. Before v2.1.268, sessions that don't fetch feature flags never reused a recorded prompt. That group includes sessions on Amazon Bedrock, Google Cloud's Agent Platform, and Microsoft Foundry. Those sessions rebuilt the prompt for every request, and `--system-prompt-snapshot` had no effect in them whichever value was passed.